After a long phone call with a client, a student in a consumer protection clinic has three chores: record the call, confirm next week's appointment in writing and update his professor on the case.

Each chore has its own command in Claude for Law School Clinics, a plugin from Anthropic's anthropics/claude-for-legal repository. `/client-comms-log [case]` keeps an append-only log per case of calls, emails, letters and in-person contacts; it is a communication record only and stores no substantive legal analysis.

`/client-letter [type]` handles routine correspondence: appointment confirmations, document requests and brief updates. Substantive advice is outside its scope and belongs to `/status client` or a conversation.

`/status [audience]` writes a case status summary that is client-facing, internal or court-ready, so he picks the internal one. The command doesn't file anything.